**Long-horizon agentic software engineering, shown in one repository**

Can an AI agent carry a development job lasting several hours through infrastructure, backend, frontend, tests and deployment with no human stepping in? Showing that is the stated purpose of anthropics/riv2025-long-horizon-coding-agent-demo, whose ONBOARDING.md calls the capability "long-horizon agentic software engineering." By that document's account, the agent moves through each phase on its own while using real development tools such as Git, CDK, Playwright and DynamoDB.